**Q: I heard Zapier gets homepage mockups out of Claude Cowork in about a quarter of an hour. True? And what's repeatable about it?**

True, by the account of Joe Stych, Head of Product Marketing at Zapier. He said he connected Claude Cowork to Zapier's homepage, a custom skill with its PMM (product marketing) guidelines, and internal tools through MCP so it could pull from Slack threads and Glean searches. Claude generates an HTML mockup, and, in his words, "After 15 minutes I'm sharing it with our team to build on." Anthropic's guide "Deploying Claude across your organization" calls the skill "a Level 2 asset doing Level 4 work," where Level 2 is building a skill and Level 4 is department-wide use. The team's PMM context travels with the tool, and anyone on the team can pick it up.